**Is there a surcharge for sending PDFs to Claude?**

*I'm drafting a cost estimate and added a line for a per-document processing fee, since I assumed the page conversion is billed separately. What rate should I put there?*

Remove that line. Claude's PDF support has no additional PDF fees, and standard API pricing applies. What you need to estimate is token usage, which depends on the amount of text extracted from the file and on its page count. A page typically uses 1,500–3,000 text tokens depending on density, and its image uses at most 1,568 visual tokens. The response's `usage` field, with `input_tokens` and `output_tokens`, reports the token consumption of a Messages API request.